**Q: Inspector TUI shows a message plus a link from my server. Keys?**

That screen is a URL elicitation, where an MCP server gives the user a message and a URL to visit. The MCP Inspector TUI displays both and accepts four keys:

- `o` opens the URL in your browser. This works for http and https URLs only.
- `Enter` reports to the server that you are done.
- `d` declines the request.
- `Esc` cancels it.

Opening the link and reporting completion are separate actions, so a typical run is `o`, then whatever the page asks for, then `Enter`. In this dialog `Esc` is itself the cancel key, whereas sampling and form dialogs respond to `Esc` with a one-line prompt first.